**How past incidents shape the first hypothesis**

Recent history informs the opening hypothesis whenever Anthropic's Claude Tag on-call agent investigates a CI incident, because each investigation begins with a read of the team's log of resolved incidents. Entries cover four things: the event, its root cause, its fix and the gotcha worth remembering. Claude adds to the log on its own. CI engineer Sachin Malhotra, writing in August 2026, identified this markdown file as `lessons.md`.